A sales rep at a logistics software vendor has just been handed an unfamiliar company name and wants background before she writes to anyone there. She isn't sure her team has ever tracked the company.

The account-research skill covers this case. It is part of the partner-built Common Room plugin in Anthropic's knowledge-work-plugins GitHub repository, and it researches a company using Common Room data, including companies not yet in the user's workspace. She can start it with an ordinary request. Its triggers include "research [company]", "tell me about [domain]", "pull up signals for [account]", "what's going on with [company]", "what's the tech stack at [domain]", "who's on the buying committee at [company]" and "who are we missing at [company]". Any other account-level question also triggers it, so she doesn't need one of those exact phrases.